An accounting firm is opening a second office, and its network admin needs staff there to reach Claude from the new building's addresses. She assumes she must contact Anthropic and wait. Claude Enterprise admins can now set up and manage their IP allowlist themselves, without going through Anthropic; this self-serve option was announced in beta on November 5, 2026. An IP allowlist limits access to most Claude products to the IP addresses the organization approves. With admin rights, she can add the new office's addresses to the approved list on her own. Because the allowlist applies to most Claude products, not all of them, she should not treat it as covering every one.